Dynamic workflows in Claude Code are scripts, written by Claude, that orchestrate many subagents at once. Typical jobs for them are a codebase-wide audit or bug sweep, a large migration such as one that touches 500 files, a research question whose sources must be cross-checked against each other, and a hard plan worth drafting from several independent angles before committing to one. They run on all paid plans (on Pro, after enabling in `/config`), with Anthropic API access, and on Amazon Bedrock, Google Cloud's Agent Platform and Microsoft Foundry.